**Annotated commit history: a recipe assistant in Go gets its first Claude API call**

**Commit 1, "add Anthropic SDK".** The author ran `go get github.com/anthropics/anthropic-sdk-go/v2` and imported `"github.com/anthropics/anthropic-sdk-go/v2"`. The `/v2` suffix belongs in both places.

**Commit 2, "create client".** The first attempt pasted a real key into the file through `option.WithAPIKey`:

```go
client := anthropic.NewClient(option.WithAPIKey("your-api-key"))
```

**Commit 3, "stop hardcoding the key".** That option exists for situations where a specific key must be injected, and a laptop prototype is not one of them. For local development the preferred form takes no arguments and finds its credentials in the environment:

```go
client := anthropic.NewClient()
```

**Commit 4, "build request".** The author let autocomplete list the typed `anthropic.ModelClaude*` constants and took one from the list. The remaining fields were correct.

**Commit 5, "choose the model deliberately".** Those constants trail behind model launches, and an SDK release may carry them only for previous-generation models. The existence of a constant says nothing about whether a model is the right choice, so the author wrote the id of Claude Opus 5.6 directly:

```go
params := anthropic.MessageNewParams{
    Model:     "claude-opus-5-6",
    MaxTokens: 16000,
    Messages: []anthropic.MessageParam{
        anthropic.NewUserMessage(anthropic.NewTextBlock("What can replace buttermilk in pancakes?")),
    },
}
```

The message is assembled from the inside out. `anthropic.NewTextBlock` wraps the question, `anthropic.NewUserMessage` marks the block as coming from the user, and the result goes into a slice of `anthropic.MessageParam` assigned to `Messages`.